An automation engineer captures screenshots from a large monitor and plans to send them to Claude at full size, letting the API shrink them. It would save her some code, and she asks whether there is a cost.

According to the README of the Anthropic Computer Use Demo in anthropics/claude-quickstarts, there is. It recommends against sending screenshots at resolutions above XGA/WXGA, two display resolution standards (XGA is 1024x768), to avoid issues related to image resizing. It states: "Relying on the image resizing behavior in the API will result in lower model accuracy and slower performance than implementing scaling in your tools directly."

The work therefore belongs in her own tool code. She scales each screenshot down to XGA before sending it, then maps the coordinates back to the monitor's original resolution proportionally.